Hana is a QA lead at a travel startup. Her team's Playwright tests are written in TypeScript, and several of them pass one day and fail the next. She would like her AI coding agent to follow sound practice when it writes new tests and repairs the unstable ones.

The Checkly plugin in the Claude marketplace includes a skill aimed at this, called `playwright-best-practices-for-agents`. According to its listing, it provides agent-first best practices for writing, structuring, debugging and stabilizing Playwright tests in TypeScript/JavaScript. The guidance is built around Playwright's agent CLI, the command-line tool named `playwright-cli`. It suits Hana's case because her language is covered, stabilizing tests is one of its stated purposes, and the practices are designed with agents in mind. She gets the skill by opening claude.com/marketplace/plugins/checkly and choosing "Add to Claude".